# Which recipients see the extra gateway header

An administrator tracing where a proxy token travels should expect it on Claude Code's sign-in, sign-in renewal, settings fetch, and model requests in a Claude apps gateway deployment. One more recipient is easy to overlook: a cloud provider that the developer has selected, Amazon Bedrock for example, also receives the same header. All of this follows from setting `customHeadersHelper`, the Claude Code key (v2.1.341 or later on the developer machine) that points to a script printing the header.